**Filling in a routing table. Claude Mythos or Claude Fable history going into Claude Opus 5.5 or Claude Sonnet 5.5: readable? Same question for Claude Opus 5 history.**

Mark every Claude Fable and Claude Mythos row as unreadable for both targets. Neither Claude Opus 5.5 nor Claude Sonnet 5.5 reads thinking blocks from any model in those two families.

The Claude Opus 5 row splits. Claude Opus 5.5 reads Claude Opus 5's thinking blocks, so that move keeps the reasoning. Claude Sonnet 5.5 doesn't read them, and it doesn't read Claude Opus 5.5's blocks either.

An unreadable block doesn't fail the call. It's dropped for that request as `model_binding_mismatch`, and the response is a 200 in both `prefix_mismatch_behavior` modes, `"error"` and `"drop_block"`.